**Q: My feature for the Anthropic Python SDK needs a package that not every user will have installed. My understanding is that it belongs in an extra and not in a dependency group. Correct?**

Correct. In the anthropic-sdk-python repository, user-facing optional dependencies are extras, declared under `[project.optional-dependencies]`. The `[dependency-groups]` table is for development only.

You also need to handle the user who hasn't installed your extra. Code that needs a missing extra raises `MissingDependencyError`, and the error names the command that fixes it, in this form:

```sh
pip install anthropic[<extra>]
```

Here `<extra>` stands for the name of the extra that the code needs.